Elena is writing a pretty-printer for nested data that her Model Context Protocol (MCP) client receives. She typed lists and key-value maps as `any`, and the compiler now catches none of her mistakes.

The MCP 2026-07-28 schema defines precise types for both containers. `JSONArray` is an array of `JSONValue` items, and `JSONObject` maps string keys to `JSONValue` values:

```ts
type JSONArray = JSONValue[];
type JSONObject = { [key: string]: JSONValue };
type JSONValue =
  | string | number | boolean | null
  | JSONObject | JSONArray;
```

`JSONValue` is a string, number, boolean, `null`, `JSONObject` or `JSONArray`, so the definitions are recursive: arrays can hold objects, and objects can hold arrays. Elena replaces `any` with these types and writes one recursive function that loops over the items of a `JSONArray` and the string keys of a `JSONObject`.